**Q: I'm in finance, not engineering, and most of what I have lives in ugly Excel files with lots of tabs. Am I right that Prophecy DataGPT is meant for people like me?**

Yes, going by what Prophecy claims for business teams. Prophecy says its DataGPT plugin for Claude takes a business team from raw data to a trusted report in plain language, and that it uses the team's own definitions in doing so. It names the spreadsheet problem specifically: DataGPT, Prophecy says, turns messy, multi-tab Excel workbooks into clean tables on the team's data platform. The plugin's tool list also includes one named `prophecy_analyze_excel`.